Designers at a landscape studio start a planting-plan agent in the morning, leave for site visits, and return hours later expecting to continue. The studio's developer is about to write checkpoint code that saves the chat and the working files to a database.

Claude Managed Agents, Anthropic's beta agent harness, makes that code unnecessary. It is stateful by design. A session, meaning one running agent instance, is long-running, holds its conversation history, sandbox state, and outputs server-side, and resumes cleanly after a pause.

That storage has a consequence the developer should note. Because the state is kept on the server, Managed Agents is not currently eligible for Zero Data Retention (ZDR) or for HIPAA Business Associate Agreement (BAA) coverage. For ZDR, the exception is self-hosted Claude Managed Agents, where the customer stores that data itself.